Having Claude carry an organization's context from one chat to the next depends on memory. Claude Academy's tutorial for nonprofits on Team and Enterprise plans has the AI use policy state whether memory is on for the organization. If the policy says it is, staff members turn the feature on themselves in the organization's Claude account, and the place to do so is Settings > Memory.